Three sets of numbers bound a Claude Tag Bundle credential that trades a signed JSON Web Token (JWT) for an access token. The JWT's validity, `jwt_lifetime_seconds`, runs from 1 to 3,600. The exchange URL and the claim fields (`token_endpoint`, `issuer`, `audience`, `subject`, `scope`) stop at 4,096 bytes apiece. The RSA key in `private_key` stops at 65,536 bytes. Breaking any of them earns a `400` without an error code from the Claude Tag API, a beta for Claude Enterprise organizations only. The credential type with these limits is `oauth2_jwt_bearer`.